**Running out of schema compilation time on the Claude API**

An organization has a share of time for compiling the JSON output schemas used with structured outputs. Once that share is exhausted, the Claude API returns HTTP 429 with the error code `schema_compilation_rate_limit_exceeded`. An application that sees this code can cut down the number of distinct schemas it submits, or it can wait and make the request again later.